Thousands of short captions a day flow through a stock photography site, each needed in Korean, Spanish and Swahili. The developer has a spreadsheet of candidate Claude models with a single column, "language quality", and plans to take the top row.

Two columns are missing. When comparing Claude model tiers for a multilingual application, quality is weighed against cost and latency. Every model has multilingual support, so all tiers are candidates.

Anthropic's zero-shot Global-MMLU benchmark scores, measured with adaptive thinking at the `max` effort level, give each language as a percentage of the same model's English score. Claude Haiku 5.5 reaches 98.1% in Spanish, 97.0% in Korean and 94.0% in Swahili. Such figures compare languages within a model and do not rank models, and gaps under about 1 percentage point are noise. The site should test its own captions, then balance the results against cost and latency.